**We run a Claude Enterprise MCP tunnel on several Docker Compose hosts and the server certificate expired. I assume I run the renewal on each host?**

No. An added Docker Compose host that copies its certificate from the first host doesn't renew. If the first host's certificate needs renewing too, do it there, then copy the new certificate to the added host.

The renewal steps built around the tunnel's setup component are for installs where that component issues the server certificate. They run in a cluster or on the first Docker Compose host. If your organization issues the server certificate itself, skip those steps and renew the certificate through the procedure for a certificate that you issue.